Designing the items of a short formative math check involves several pieces of work: analyzing the coherence map, ranking documented student errors against the one idea within the standard that the teacher has confirmed as the focus, using the misconception-to-stem map, designing items by rigor, and writing notes for the teacher. Claude is directed to take these from the subject file's build section during Step 4 (Build the check) of k12-check-for-understanding, one of the skills in Anthropic's k12-teacher-skills GitHub repository.